Where can a developer look up which storage a workspace uses for review cases and conversation records? The question comes from someone finishing a warehouse voice-picking helper, who has been hunting through Google Cloud folders for an answer.

The place is the Claude Console. For a workspace that uses Enterprise Frontier Safeguards (EFS), in beta on Claude Models on Google Cloud (Anthropic managed):

1. Open the Workspaces page at https://platform.claude.com/settings/workspaces.
2. Select the workspace created for EFS.
3. Under **Data retention**, read the **Cases, transcripts** field.

The expected value is the organization's own bucket. Two outcomes call for stopping: the field isn't there at all, or it displays something other than that bucket. In either case the developer contacts the Anthropic account team and holds real traffic back from the workspace until that has happened.